**Forty replies overnight, or a week away from a channel**

You open Slack and find that a thread grew to forty replies while you slept, or you realize a channel has gone unread for a week. Both call for a single summary of what was said. The tool for this is a one-off recap from Claude Tag: mention @Claude in the channel or thread, say what you want summarized, and the recap is posted back once.